To draw a horizontal line across a Word page, the right tool is a bottom border on a paragraph, not a table. To run a row of dots out to text aligned at the right of the same line, typed periods and space padding are likewise the wrong tools. That effect comes from placing a `PositionalTab` in a `TextRun`, with `alignment: PositionalTabAlignment.RIGHT` and `leader: PositionalTabLeader.DOT`. Both recommendations are among the gotchas for docx-js, the `docx` npm package, in Anthropic's docx skill for Claude.